Every month, Priya, an engineering director, asks six team leads to report their Claude Code usage and pastes the answers into a spreadsheet. She also has no way to cap one team's spending, and each developer handles credentials on their own.

An LLM gateway addresses all three problems. This is a service that sits between Claude Code and the cloud provider and takes care of authentication and routing. It is the right choice when an organization needs centralized usage tracking across teams, custom rate limits or budgets, or central management of authentication.

Priya's platform group points Claude Code at the gateway through an environment variable: `ANTHROPIC_BASE_URL`, `ANTHROPIC_BEDROCK_BASE_URL`, `ANTHROPIC_AWS_BASE_URL`, `ANTHROPIC_VERTEX_BASE_URL`, or `ANTHROPIC_FOUNDRY_BASE_URL`. If the company also forces outbound traffic through a corporate proxy, that separate configuration can run alongside the gateway.